The document template of the design-system skill, part of Anthropic's Design plugin, structures a write-up of one component. It begins with a description and a table of variants showing when to use each. A props table gives the property, type, default and description. A states table records visuals and behavior for default, hover, active, disabled and loading. Accessibility notes, a do's and don'ts table and a framework-appropriate code example finish the page.